**A company linked our app for billing, and individuals also log in with Claude. Are both of those "sign-in connections"?**

They're different things. An organization that linked your app for billing is managed as a linked customer. A sign-in connection, part of signing in with Claude (a Beta Service), is the lasting link between your app and one user's Claude account.

Sign-in connections concern you when you store users' refresh tokens, when a user asks whether your app is linked to their account, when you need to end one user's access (after a token leak, for instance), or when a refresh that used to work returns an error. If your app needs a user's details only at sign-in, the plain sign-in flow is the one to follow.